**Worked example: from tokens to CCUs on Claude Platform on AWS**

Claude Platform on AWS invoices in Claude Consumption Units (CCUs), a marketplace invoicing unit priced at a fixed $0.01 USD. Anthropic first rates token usage in USD at the standard per-model, per-feature rates, then applies any negotiated discount, converts the remaining amount to CCUs, and reports the quantity to AWS Marketplace. Claude in Microsoft Foundry follows the same sequence with the Azure Marketplace.

Suppose a workload on Claude Opus 5.5 uses 10 million base input tokens and 2 million output tokens. That model costs $4 per million input tokens and $20 per million output tokens.

1. Input is 10 × $4 = $40.
2. Output is 2 × $20 = $40.
3. The rated total is $80.
4. With no discount, $80 ÷ $0.01 = 8,000 CCU.

Now assume a hypothetical negotiated discount of 20 percent. The fees fall to $64, and 6,400 CCU are metered. Each CCU still costs $0.01, because discounts take effect at the token-to-CCU conversion and appear as a smaller quantity.

Inference geography changes the USD rating as well. For Claude 4.6 and later models on Claude Platform on AWS, this setting applies a 1.1x pricing multiplier:

```json
{ "inference_geo": "us" }
```

With that setting and no discount, the workload is rated at $80 × 1.1 = $88, or 8,800 CCU. Under the default, `inference_geo: "global"`, standard pricing holds and the figure remains 8,000 CCU.

All of these amounts exclude tax, since metering is pre-tax and AWS Marketplace handles tax.